Telling a 404 apart from other upstream failures requires that the HTTP status survive on the thrown error. The sample MCP (Model Context Protocol) server in Anthropic's mcp-builder skill, built on TypeScript SDK v2, passes the status along each time a response is not OK:

```typescript
if (!response.ok) throw new ApiError(response.status);
```

The number remains readable to callers because the constructor is declared as `constructor(readonly status: number)`. The class that carries it is defined as `class ApiError extends Error`.